**The `user.message` event**

`user.message` is the event type that delivers a task to a Claude Managed Agents session. In the Anthropic Python SDK it is sent with `client.beta.sessions.events.send`, which takes a `session_id` and a list of `events`. The event's `content` is a list of blocks, here a single `text` block. A session is not limited to one such event: after a turn ends, another `user.message` can go to the same session.

```python
client.beta.sessions.events.send(
    session_id=session.id,
    events=[
        {
            "type": "user.message",
            "content": [
                {"type": "text", "text": "Make every test in test_calc.py pass."}
            ],
        }
    ],
)
```